Genealogy searches can run on and on, and the solo developer of a family-history service charges a flat fee per report. A home-made timer cuts runs off after a while, but elapsed minutes say little about money spent.

Claude Managed Agents (beta, header `anthropic-beta: managed-agents-2026-04-01`) has a direct control. The optional `budget` field on the CreateSession request is a hard dollar cap on the session's list-priced spend:

```json
{
  "agent": "agent_abc123",
  "environment_id": "env_abc123",
  "budget": {
    "type": "limit",
    "max_list_cost": { "amount": "800", "currency": "USD" }
  }
}
```

The `amount` is an integer written as a string, in minor units. Those units are cents, so `"800"` means $8.00 and `"2500"` means $25.00. Writing `"8"` would cap the session at eight cents. `USD` is the only currency. The cap has to be set at creation, because a session update can change or remove a budget but never add one.